A night-shift supervisor at a plastics molder has a recurring frustration. When a line fails at 2 a.m., someone eventually works out the cause, but the explanation rarely makes it into the figures that managers read the next morning.

Claude for Manufacturing, a plugin on the claude.com marketplace, has a skill for that handoff, named breakdown-to-next-report. According to its listing, the skill "Runs the chain from a machine going down to the diagnosis landing in tomorrow's production report". Along the way it reads inputs that include the sensor window and the maintenance history with its free-text close-out notes, the remarks technicians write in their own words.

The plugin also lists breakdown-diagnosis and daily-production-report as separate skills. The supervisor's need spans the failure, the diagnosis and the next day's report, which is the whole chain that breakdown-to-next-report covers.